An engineering manager, Yuki, hears that some firms now let AI write most of their code and wants to know what one such company actually reported, and which part was still an aim.

Anthropic's case study on Quantium separates the two. After Quantium's technical teams adopted Claude for coding, its top-performing teams had the majority of their code written by AI, and tasks that previously took days were being completed in hours. That result applied to the top-performing teams. Across the company, adoption was described as rapidly expanding, and Quantium was targeting AI-driven development for the vast majority of all its coding work. When Yuki cites Quantium, the majority-AI figure belongs to its best teams, while the "vast majority of all coding work" was a goal Quantium had set.